Some contracts call for a person's decision before a material contracts disclosure schedule is settled. An oral agreement or side letter may or may not count. A contract may satisfy a prong (a condition of the purchase agreement's Material Contract definition) yet be headed for termination anyway. Another may fall just short of the dollar threshold while being important to the business. Claude is told to flag all three situations for a human by material-contract-schedule, a skill in the corporate-legal plugin of Anthropic's claude-for-legal repository.